At an event-catering company, refused menu proposals wait for a staff member to press "try again", sometimes after lunch. The proposals come from claude-sonnet-5-5 with Resumable Messages enabled (a Claude API beta, header `resumption-2026-10-08`).

That delay is too long for a handoff. When `stop_details.resumption.type` is `available_on_other_model`, the retry must go out within 5 minutes, so it should be automatic. The request changes as follows:

1. `resumption.token` is set to the token from the refusal.
2. `model` names a model that a fallback credit retry allows.
3. `fallbacks` is left out.

The app also chooses whether `messages` ends in the turn's complete blocks (take over) or has none of them (start again). If the conversation is on a message thread, the retry sends the full conversation, either in a new create request or without `thread`.